**First Java SDK version with Claude 4, Files API, code execution and MCP connector**

Java developers who wanted the Claude 4 models, the Files API, the code execution tool or the connector for MCP (Model Context Protocol) gained all four in a single release of anthropic-sdk-java. That release also let callers pass certain params by position. It was version 2.0.0, a major version with breaking changes, published on 2025-05-22.